Kwame, an epidemiologist, was used to getting a review after each response without asking for it. Since moving from the Claude Science desktop app to Claude, he has finished several responses and noticed that no review appeared on its own.

The feature he is missing is the Reviewer. In the old desktop app, now closed, the Reviewer ran by itself after responses, except on the Pro plan. Claude Science in Claude gives him two ways to get it. He can run the Reviewer himself from the chat's activity panel whenever he wants a review, or he can turn on auto-review. Auto-review comes with a cost: it draws down his usage faster. Running the Reviewer by hand from the activity panel lets him choose which responses get reviewed.